**Q: What stops the agent that repairs proofs in math-olympiad from shrugging off a suspiciously clean one-line step and saying it's fine?**

A stronger prompt does. In the math-olympiad skill (anthropics/claude-plugins-official), verifier pattern #40 flags a one-line proof that is too clean. If that pattern fired, the reviser, the agent that fixes holes found in verification, gets the Adversarial Brief template from §7 of `references/adversarial_prompts.md`. The brief forces a binary choice: "the general lemma is obviously false (here's a 2×2 counterexample) — so either find what's special about THIS case, or find where the proof breaks." With only those two outcomes available, the skill says the reviser can't return "looks fine."